Jonas looks after developer tooling for two hundred engineers who use Claude Code. He would like to handle the organization's centrally managed configuration from the Ruby scripts that already do his other admin chores, including work with plugins.

Anthropic Ruby SDK 2.11.0, released on 2026-11-19, added Claude Code managed settings to the Admin API. With that version or a later one, his scripts can work with those settings through the Admin API support in the SDK.

The release also added the `sandbox_egress_restricted` error to the Admin API plugin methods. Since Jonas's scripts call those plugin methods, he should add a case for that exact error name to their error handling when he upgrades.